Sofia, who automates work for a small marketing agency, has drafted MCP tools with labels like "Messages" and "newItem" and wants a consistent way of naming them before teammates add more. The mcp-builder skill's Node/TypeScript guide for MCP SDK v2 uses snake_case names (lowercase words joined by underscores) that are action-oriented and begin with a service prefix: `slack_send_message`, `github_create_issue`, `asana_list_tasks`.

Beyond the name, every tool gets a `title`, which is its display name, a `description`, an `inputSchema` if it takes arguments, and `annotations`. The guide's minimal example shows all four:

```typescript
server.registerTool(
  "example_greet",
  {
    title: "Greet",
    description: "Greet someone by name",
    inputSchema: z.object({ name: z.string().describe("Who to greet") }),
    annotations: { readOnlyHint: true }
  },
  async ({ name }) => ({ content: [{ type: "text", text: `Hello, ${name}!` }] })
);
```

Sofia renames each tool with its service first and an action after it.